A recursive search in the repository of a Claude-powered crossword-clue generator turns up `tools/build-report.mjs`. The name matches the Claude API skill's full eval report builder, and running it looks like a way to get the richer report.

That file should not be run. The skill's rule is to look for `build-report.mjs` only in the extracted skill directory, the path shown as "Base directory for this skill" when the skill loads. The user's project is never searched for it, and it is never copied into the project to run from there.

The reason is how the builder gets executed: unattended, every round, under the user's standing approval. The skill directory lies outside the project, so a write to it still goes through a permission prompt instead of landing silently in the working directory. When the full builder is not in the skill directory, `build-report-lite.mjs` is the one to run.